A platform engineer at a logistics company sends Claude Code metrics over gRPC and logs over HTTP to a collector that demands a certificate from every client. She set one pair of certificate variables, and only the metrics get through.

Claude Code's OpenTelemetry export supports mTLS (mutual TLS, where the client also presents a certificate), but the variables depend on the OTLP protocol each signal uses. That protocol comes from `OTEL_EXPORTER_OTLP_PROTOCOL` or a per-signal override such as `OTEL_EXPORTER_OTLP_LOGS_PROTOCOL`. The rule is the same for metrics, logs, and traces (beta).

Her gRPC metrics use `OTEL_EXPORTER_OTLP_CLIENT_KEY` and `OTEL_EXPORTER_OTLP_CLIENT_CERTIFICATE`. Her `http/protobuf` logs need `CLAUDE_CODE_CLIENT_CERT` and `CLAUDE_CODE_CLIENT_KEY` instead. One exception applies: sessions exporting to the Enterprise Admin Console's collector use the HTTP variables, whichever protocol was chosen in the console.